**The Claude Enterprise security center**

On November 5, 2026, Anthropic released the security center in beta for Claude Enterprise. It is a new page inside Organization settings, and its purpose is to compare an organization's Claude settings with Anthropic's recommendations.

The page gathers Claude's security settings for three products: chat, Cowork, and Claude Code. All three sets appear on one page, where they are compared with Anthropic's configuration best practices.

The unit of the page is the control, meaning an individual security setting under review. Every control is presented with up to three pieces of information:

1. The current value, which is what the organization has in place now.
2. The recommended value, where there is one. A recommendation is not promised for every control.
3. A link to the setting, which shows where the value can be changed.

Reading the first item against the second tells a reviewer whether the organization's configuration matches Anthropic's recommendation, and the third item leads to the place where a difference can be addressed.

Anthropic sets a limit on what the comparison means. In its words, the security center "is guidance, not a certification or a guarantee of compliance with any law or standard." An organization whose values match the recommendations has followed Anthropic's configuration guidance, and it has not thereby been certified or guaranteed compliant.